**One tool call where two might be expected**

Answering "How about MUG-9? Can both share one order?" takes two pieces of data: the product's record and its supplier's terms. In Anthropic's illustrative inventory agent for the Claude API, which calls `claude-opus-5-6`, only the product is looked up with the `get_record` tool. Supplier SUP-2 was already fetched while answering the previous question about MUG-7, so Claude reads it from there. This reuse depends on the agent keeping its complete `messages` history, earlier tool results included, from one turn to the next.